Tom set up a department label in Claude Desktop on 3P for a university's administrative staff. It shows up on projects, but most staff ask quick one-off questions outside any project and report that they can't add the label there.

The label is a usage tag (beta), defined by the administrator in the `usageTags` setting to track cost. Its optional `chatsAndSessions` field decides whether users can add the tag to chats, sessions, and scheduled tasks that aren't in a project. The field takes `off`, `optional`, or `required`, and the default is `off`, which explains what the staff see. Tom changes it:

```json
{
  "usageTags": [
    { "name": "department", "chatsAndSessions": "optional" }
  ]
}
```

With `required` instead, the first message waits until the tag has a value. The field needs Claude Desktop 19.28495.1 or later, and earlier versions ignore it.